**A tally button that looks stuck at zero**

Mei, a QA tester, wants a pane in Claude Code that counts how many times she reproduces a flaky bug. In her first mod (a plugin that draws its own interface), pressing the button adds to a variable, but the number on screen never moves.

Claude Code cannot see module variables change, so the mod must ask for its render sites, the places it draws, to be drawn again. The call is `$.ui.invalidate('ui.render')`, made right after the data changes:

```javascript
let count = 0

on('ui.render', { component: 'Pane' }, async ($, e, next) => {
  if (e.requestId !== 'counter') return next(e)
  const { Box, Text, Button } = $.ui.resolve(e)
  return Box({
    flexDirection: 'row',
    columnGap: 2,
    children: [
      Button({
        key: 'more',
        label: 'Add one',
        onPress: () => {
          count += 1
          $.ui.invalidate('ui.render')
        },
      }),
      Text({ children: ['Count: ' + count] }),
    ],
  })
})
```

Now every press raises the displayed count.